A cloud administrator at a logistics company likes to limit every integration by choosing the narrowest access scopes. After linking Claude to a Google Cloud identity, he searches the settings for a place to pick them and finds none.

No such setting exists. For a Google Cloud identity connected through Claude Tag's federated agent access, the token exchange, the step where Claude obtains its Google credential, always requests one OAuth scope:

```
https://www.googleapis.com/auth/cloud-platform
```

Google Cloud APIs accept that scope, and IAM decides what the credential can do on those APIs. So he limits or widens Claude's access through the IAM permissions of the service account, or of the federated identity when no service account is named. The fixed scope also means that APIs needing an OAuth scope of their own, such as Google Drive, Calendar, and Gmail, answer 403 whatever IAM allows.